**I have a bunch of old family photos that are scratched and faded. Is there a Claude plugin that fixes them without changing how people look?**

The Claude marketplace lists a plugin called Photo Restoration that is meant for this job. It works on old or damaged photos from your MegaScenes library. According to its listing, it repairs five kinds of damage: scratches, tears, creases, stains and faded colors. On your concern about people's looks, the listing describes the result as "the same photo with the same people." Keep in mind that the stated input is your MegaScenes library, so that is where the listing expects the photos to come from.